Why must an MCP server check its callers when Anthropic already limits who can use the tunnel in front of it? In Claude Enterprise, that limit on MCP tunnel access keeps out callers on the internet. It doesn't prevent a system on the path from Anthropic to your proxy from sending the proxy its own traffic, and the TLS session can't establish that Anthropic originated a request. The threat is known as injected requests, and authentication on every MCP server is the required defense.